How does a `data.csv` stored on your PHP server end up where a Claude Managed Agents agent can work on it? The transfer has two stages. Your code first sends the file's contents to the platform and receives a file ID in return, which is the job of `$client->files->upload(...)`. It then creates the session and names that ID, together with the path where the file should be mounted, in the `resources` argument of `$client->beta->sessions->create(...)`. With PHP SDK 1.0.0 or later, one such entry looks like this:

```php
resources: [
    BetaManagedAgentsFileResourceParams::with(fileID: $file->id, mountPath: '/data.csv'),
],
```